**The `Implementation` interface as extended by SEP-973**

`Implementation` describes a Model Context Protocol (MCP) implementation. SEP-973, a proposal created 2025-07-15, gives it this TypeScript form:

```typescript
export interface Implementation extends BaseMetadata {
  version: string;
  icons?: Icon[];
  websiteUrl?: string;
}
```

The optional `icons` list is something clients can use to display the implementation in a user interface. The optional `websiteUrl` is the URL of the implementation's website. For requirements changed after the proposal was finalized, the current MCP specification applies.